"Can you run that one again so we can see what it did?" asks a product manager whenever a score looks strange in the tests for a board-game rules helper built on the Claude API.

Saved trajectories make the re-run unnecessary. A trajectory is the stored record of one trial of one case: messages, tool calls and results, errors, and what the grader received and returned. Reading it lets the developer attribute a surprising score either to the model or to a bug in the eval, using the very attempt that produced the number.

The same data feeds the eval report. In the full viewer, the Transcripts tab renders the trajectories. In the lite version, the per-case rows link to them. The product manager can open the odd case from either version of the report.